The Value Lens is one of two lenses that Claude Academy's AI Fluency for Creative Work course uses to analyze creative practice. Its dimensions matter more, not less, as the production constraints of Time, Effort and Resources fall. The course's reasoning is structural: when baseline output is cheap, the differentiator is what the work is for and what makes it specific. The Production Lens video closes on this observation.